**Kickoff checklist: before the first message is sent in a claude.ai project**

Use this list when your Claude Enterprise organization charges Claude spend back through project tags, labels such as `team` set to `legal`. The code uses the Python SDK and the beta Admin API.

- [ ] **Identify the kind of project.** Both kinds accept tags. A classic project is a bundle of chats with a `claude_proj_` ID. A project in the new projects experience is a single continuing conversation where Claude coordinates related work, and its ID starts with `chan_`.
- [ ] **Record the ID.** For a `chan_` project, ask anyone who can open it to send the URL text between `/project/` and any question mark. It goes in the same argument that would hold a `claude_proj_` ID.
- [ ] **Write all the tags together.** One update can carry several:

```python
client = anthropic.Anthropic()

client.beta.organization.apps.projects.tags.update(
    project_id,
    tags={"cost_code": "CC-4410", "team": "legal"},
)
```

- [ ] **Treat a refusal as total.** One rejected tag means that none were applied. Fix it and send the request again. Tags left out of the map are never altered.
- [ ] **Open the project to the team only after the update succeeds.** Counting under a value begins when the tag is set, and earlier usage isn't added later.
- [ ] **Keep a value in place while work continues.** Usage during a stretch with no value for a tag key stays untagged permanently, even if the tag comes back.
- [ ] **Repeat this list after an upgrade.** When a classic project moves to the new projects experience, new work happens in the upgraded project, which has a separate ID.